**Tracing copies of a template**

Lucas, a finance manager, built a budget calculator as a Claude artifact. Variants keep appearing in other teams, and he wants to know which ones began as copies of his.

His administrator queries the Compliance API for `claude_artifact_duplicated`, logged when a user duplicates an artifact they could view into a new artifact that they own:

```
GET /v1/compliance/activities?activity_types[]=claude_artifact_duplicated
```

The administrator keeps results where `source_claude_artifact_id` matches Lucas's artifact. In each, `claude_artifact_id` is the new artifact, owned by the actor and independent of the original, and `actor` is the user who made the copy. The optional, nullable `source_claude_artifact_version_id` shows which version was copied. Duplication does not modify the source artifact, so Lucas's calculator stays as he left it.